# One endpoint, three hosts: listing compliance review notices

List Review Notices is a beta endpoint in the Claude API's compliance group. A `GET` on `/v1/compliance/review/notices` returns the notices that Anthropic has sent to organizations, such as a request to respond to a case, a question, a warning, or word of an action taken. It has request examples for three hosts, and the trailing path `/v1/compliance/review/notices` is the same on each one.

The first host is Anthropic's own, `https://api.anthropic.com`, where the path follows the hostname directly.

Claude Platform on AWS puts the AWS region inside the hostname. With the region stored in the shell variable `AWS_REGION`, the address is:

```
https://aws-external-anthropic.$AWS_REGION.api.aws/v1/compliance/review/notices
```

Google Cloud (Anthropic managed) takes the opposite approach. Its hostname, `claude.googleapis.com`, is fixed, and the variable part moves into the path, which names the Google Cloud project and uses `global` as the location:

```
https://claude.googleapis.com/v1/projects/$ANTHROPIC_GOOGLE_CLOUD_PROJECT/locations/global/claudeOrganization/invoke/v1/compliance/review/notices
```

That Google Cloud address contains `/v1/` twice. The first occurrence begins the project prefix, which ends with `claudeOrganization/invoke`, and the second begins the endpoint's own path.

The version header stays constant. The AWS request and the Google Cloud request each send `anthropic-version: 2026-10-21`, which matches the value in the `api.anthropic.com` request. A script that moves from one host to another changes its URL and its credentials but can keep that header line as it is.